**I'm new to the Model Context Protocol. When a tool refuses the model's input, does the model actually get to read the reason?**

It depends on how the server reports the failure. Under MCP proposal SEP-1303 (created 2025-08-05, status Final), a Tool Execution Error, which is a tool result carrying `"isError": true`, is visible to the model. The validation message reaches the model, so it can work out what was wrong and send `tools/call` again with corrected arguments. The other mechanism, a Protocol Error, is a standard JSON-RPC error that the MCP client catches at the application level, and the model doesn't see it. SEP-1303 is preserved as a historical record, and the current MCP specification holds the authoritative rules.